**The Basic Bargain in the claude-code-playground Contributor License Agreement**

A contributor license agreement (CLA) sets out the license terms under which a person or entity submits work to a project. The GitHub repository anthropics/claude-code-playground keeps one in its CLA.md file: an Individual Contributor License Agreement, version 2.2. It names the claude-code-playground project as owned and managed by Anthropic, PBC, which the text calls the "Company."

The agreement opens by explaining why it exists. Anthropic, PBC must have a signed CLA on file from each contributor so that the intellectual property license accompanying contributions is clear. By its own description, the document protects the contributor as well as the Company and its users, and it states that it "does not change your rights to use your own Contributions for any other purpose."

Each side gives something. The contributor accepts the terms for contributions submitted to the Company, both present ones and future ones. Anthropic, PBC makes a commitment in return: it shall not use those contributions in a way that is contrary to the public benefit, or in a way that is inconsistent with its bylaws in effect at the time of the contribution. The bylaws that matter are therefore the ones that applied when the contribution was made.

What passes to the Company is a license, and the contributor keeps the rest. Apart from the license granted to Anthropic, PBC and to recipients of software that Anthropic, PBC distributes, the contributor reserves all right, title, and interest in and to the contributions.

The repository's README adds that the project, maintained by the Anthropic DevRel team, is not accepting outside contributions yet.